After answering a research survey inside Claude Pro in November 2026, a freelance illustrator wondered whether Anthropic had kept only her typed answers or something more.

Her survey was an Anthropic Interviewer session. Anthropic Interviewer is the research survey tool on Anthropic's consumer products, such as Claude Free, Pro and Max. For sessions completed on or after September 29, 2026, Anthropic collects four kinds of information: the responses given during the interview, any associated survey or study metadata, associated account data, and metadata about participation, such as timestamps and session identifiers. Anthropic's collective name for all of this is "Study Participation Data". Her answers are thus one part of a larger record. To learn more about how that data is handled, she can read Anthropic's Privacy Policy.